**Q: A rule change just landed. With the regulatory-legal plugin, how do I see what's new right now and check it against our policies? Our policy folder isn't hooked up yet.**

Two skills in this claude-for-legal plugin cover that. To check the regulatory feeds immediately and get a report of what's new, run:

```
/regulatory-legal:reg-feed-watcher
```

To compare one specific regulatory change with your policy library, run the diff, where `[reg]` stands for the change in question:

```
/regulatory-legal:policy-diff [reg]
```

Policy diff normally compares against the policies the plugin has indexed. Since your library isn't connected, the diff will run against whatever you paste in instead.